Beekeepers using a hive-tracking app export a season of weight readings and want a trend chart back. The developer's prototype pastes thousands of rows into the prompt and has no way to hand over a finished image.

Pairing the Files API with the code execution tool covers both ends. On the way in, the app uploads the readings through the Files API so that Claude can analyze them in the tool's sandboxed container. On the way out, the app downloads the chart that code execution created, using `GET /v1/files/{file_id}/content`, or `client.files.download()` in the Python SDK. The created file persists until it is deleted.

One billing detail matters: when files are included in a request, they are preloaded onto the container, so execution time is billed even if the tool isn't called. Code execution is free when the request includes `web_search_20260209`, `web_fetch_20260209` or a later version.